**First-run checklist for a Managed Agents poller host**

Work through these items before a machine begins claiming sessions for self-hosted Claude Managed Agents, which is in beta on the Claude API and Claude Platform on AWS. The setup has three parts: a poller (the `ant` CLI process that claims work items), a Bash spawn script named `spawn.sh`, and a sandbox image.

1. **Is `jq` installed on this host?** The script needs it to pull the session's secret out of the work item JSON that arrives on standard input:

   ```bash
   ANTHROPIC_WORK_SECRET="$(jq -r '.secret // empty')"
   export ANTHROPIC_WORK_SECRET
   ```

2. **Does the image's base provide `/bin/bash`?** That is the base image's stated requirement. The example build uses `curl` solely to download `ant`.

3. **Do you need `ANTHROPIC_BASE_URL`?** Set it on this host if so, because the script sees it in no other case. The poller itself supplies `ANTHROPIC_SESSION_ID`, `ANTHROPIC_WORK_ID`, `ANTHROPIC_ENVIRONMENT_ID`, and `ANTHROPIC_ENVIRONMENT_KEY`. The environment key stays on the host and is not passed to the container.

4. **Where will results land?** Pick a host directory, shown here as `/host/outputs`. The script makes a subfolder for each session and mounts it, so files outlive the `docker run --rm` container:

   ```bash
   mkdir -p "/host/outputs/$ANTHROPIC_SESSION_ID"
   # docker run option:
   #   -v "/host/outputs/$ANTHROPIC_SESSION_ID":/workspace
   ```

   Expect more than deliverables there: scratch files and the downloaded `skills/` tree are captured too.

5. **Start polling.**

   ```bash
   ant beta:worker poll --on-work ./spawn.sh
   ```

   Each claimed work item triggers one run of `spawn.sh`, and each run starts a fresh sandbox for one session and hands it the session details.